**Q: What's the green light for pulling Anthropic's permissions off an S3 bucket we no longer use for EFS, and how do we pull them?**

Wait for one of two signals: the delete of the bucket's storage destination finishes, or your Anthropic account team tells you to go ahead. A **Deleting** status under **Storage destinations** in the Claude Console means that Anthropic is still finishing the delete. After that, you end access for Enterprise Frontier Safeguards (EFS, in beta) by removing the bucket's IAM roles with whichever tool created them. CloudFormation users delete the bucket's stack, and Terraform users run the removal command from the Terraform file's header. If your own tooling created the roles, delete that bucket's IAM roles.